# Change request: upgrade two self-hosted Claude Managed Agents deployments from 0.16.0 to 0.20.0

**Scope:** a production deployment on Kubernetes with the egress gateway, and a development deployment on Docker Compose.

## Production, while 0.16.0 still runs

- Set `dispatcher.retentionDays` to `0` and apply it to the old release through Argo CD. Above `0`, release 0.17.0 and earlier can delete files that a session still needs.
- Copy needed files from the `/workspace` volumes of sessions that were deleted or lost in a restore. An upgrade from 0.16.0 or earlier can delete those volumes permanently.

## Production, egress gateway

Both items apply from 0.17.0 or earlier.

- Our sandbox values file sets a lower memory limit, so raise `egress.gateway.resources.limits.memory` to `1Gi`. Passing `--reuse-values` would require the same setting. A smaller limit can exhaust the gateway's memory and cut off sandboxes.
- Delete the IPv6 entries from `egress.gateway.internalCIDRs`, because the chart refuses them. Verify that the gateway reaches the Kubernetes API, DNS, and the server without that list.

## Development

A vault credential refers to the dotless host `proxy`, which stops resolving after an upgrade from 0.17.0 or earlier. The name stays, since tokens and credentials depend on it. The same holds for such names in an `issuer_url` or in a URL used by an existing session. Map it in `docker-compose.yml`, and repeat the mapping for any `cma-egress` service:

```yaml
services:
  cma-server:
    extra_hosts:
      - "proxy:10.0.0.12"
```

All other dotless names for outside hosts change to fully qualified names.

Disk space on this host is limited, and each session's `/workspace` usually stays for 7 idle days after an upgrade from 0.16.0 or earlier. Leave room for the workspaces, and set `CMA_SANDBOX_WORKSPACE_KEEP` in `.env` to `3d` to shorten the period.